`str_replace_based_edit_tool` is the name to give the text editor tool when code moves from Claude Sonnet 4 to Claude Sonnet 5.6. The version must be `text_editor_20250728`, since Claude Sonnet 5.6 takes no other version of that tool. Any code that deals with the `undo_edit` command should be deleted during the same migration. Applications that also use the code execution tool should upgrade it to `code_execution_20260521`.